An operations analyst at a staffing agency is sketching a set of agents and wants to know which structural choices keep them lean. Shahboz Ibragimov of Anthropic's Japan team wrote on October 16, 2026 that most of what keeps his Nakama fleet on Claude Managed Agents efficient is how he designed it, and he pointed to three things. First, each agent has one job, so its instructions stay focused on that job. Second, each working agent runs on a schedule, so it wakes up, does its pass and stops. Third, the agents share memory, so a correction made once is reused everywhere. As an example, he fixes a phrasing once in the drafts of Henji, his reply agent, and the agents Sabaki and Nokori stop making the same mistake.